A school IT administrator types out table and column names by hand so that Claude can write queries against a SQLite file of timetables. Typos keep creeping in.

SQLite can report its own structure, and the Claude Cookbook's Text to SQL guide (September 23, 2024) reads it from there when preparing a schema for Retrieval Augmented Generation (RAG), the technique of sending Claude only the columns relevant to a question. One query lists the tables, and `PRAGMA table_info(<table>)` returns a row per column, in which `col[1]` is the column name and `col[2]` is the column type. In Python:

```python
import sqlite3

DATABASE_PATH = "data/data.db"

with sqlite3.connect(DATABASE_PATH) as conn:
    cursor = conn.cursor()
    cursor.execute("SELECT name FROM sqlite_master WHERE type='table';")
    for table in cursor.fetchall():
        for col in cursor.execute(f"PRAGMA table_info({table[0]})").fetchall():
            print(table[0], col[1], col[2])
```

The guide then embeds these table, column and type triples for search.